An operations lead at an online furniture shop, Marcus, is comfortable with an AI assistant looking at campaign numbers. He feels differently about it editing things, and more strongly still about it removing them. He wants to treat these three activities as separate decisions.

The Customer.io connector for Claude is arranged that way. Reads go through the tool `cio_read_api`, writes go through `cio_write_api`, and deletes go through `cio_delete_api`. Because each kind of operation has its own tool, Marcus can approve each kind on its own, and saying yes to reading his Customer.io workspace is a different choice from saying yes to changing it. Deletes carry an extra condition: in Claude's apps, every delete needs his approval, and that approval can't be set to always allow.